**Q: What audio codecs does Zoom's `@zoom/rtms` SDK offer, and which number is PCM?**

PCM is `codec: 1`, listed as L16 (PCM). The SDK Quickstart in the partner-built Zoom plugin's RTMS skill gives four values for the `codec` field that you pass to `client.setAudioParams`:

| `codec` | Format |
|---|---|
| 1 | L16 (PCM) |
| 2 | G.711 |
| 3 | G.722 |
| 4 | OPUS |

OPUS is the default. A separate field, `contentType`, has two options: 1 for RTP and 2 for RAW_AUDIO. The quickstart's own example pairs `contentType: 2` with `codec: 4`, meaning RAW_AUDIO with OPUS. Set these values before calling `client.join(payload)`.